**Token endpoint host for MCP OAuth credentials**

The token endpoint's host is the second allowlist entry that an MCP connection needs on a self-hosted Claude Managed Agents server when it uses OAuth credentials. The first entry is the host of the MCP server itself, which every MCP connection requires. Both hosts are added to the server's allowlist for MCP servers. This setup comes on top of what the hosted MCP connector and vault guides describe for connecting a server and storing its token.